**Spend limits and Rate limits pages for custom rate limit organizations**

The Spend limits page (platform.claude.com/spending/spend-limits) and the Rate limits page (platform.claude.com/spending/rate-limits) in the Claude Console are where a Claude API organization with custom rate limits sets its protective limits. Spend limits are configured on the first page, and workspace rate limits on the second. Together they act as a safeguard against unexpected usage caused by a leaked API key or an errant script. This recommendation applies to organizations on custom rate limits.